Claude Design usage per member, namely projects created, projects worked in, sessions and messages, is available to Claude Enterprise organizations from List User Activity, `GET /v1/organizations/analytics/users`, using an API key scoped to `read:analytics`. Those four measures are `distinct_projects_created_count`, `distinct_projects_used_count`, `distinct_session_count` and `message_count`, grouped in the `design_metrics` object. The worked-in project count and the session count are estimates in date-range queries (error typically below 2%), and an aggregated row shows null for either one if its distinct count cannot be computed.